**The reported target in an oversized-image rejection**

The reported target is the size named in the error that the Claude Messages API returns when an image marked `"oversized_image": "error"` (in its `transformations` field) would be resized. The API checks the image against the limits of each model named on the request. The target is therefore the largest size, at the image's own aspect ratio, that all of those models accept. Scale the image to it and send the request again. Alternatively, change that image's setting to `"downsize"` so that Claude resizes it automatically.